`git status`, `git diff` and `git log`, when run by Claude, started asking first under one condition in Claude Code 2.1.349, released December 16, 2026: you trusted only a folder inside the repository. Auto mode was the exception and did not ask. To avoid the prompt, you trusted the repository's top folder, or used `--add-dir ~` if that top folder was your home.